**Handoff note: the shipment-tracking tool loop on the Claude Messages API**

You are taking over a service that answers questions such as "Where is my parcel?" by letting Claude call a tracking tool. The next task on the list is adding adaptive thinking, in which Claude's reasoning is handled as thinking blocks. Three points will save you time.

**One lookup means two requests.** The logs show a pair of requests and a pair of responses behind a single tool call, and newcomers sometimes take the second request for a retry. Anthropic's example "Reading the requests of a Messages API tool loop" follows the two requests and responses behind one tool call, field by field. Read it next to our logs before changing anything.

**The tools can stay.** A teammate asked whether turning on thinking means giving up the tracking tool. It does not, because adaptive thinking works together with tool use. That holds for a question that needs one tool call, and also for a question about three parcels that needs several.

**Our message-building code needs a review.** It was written before thinking blocks were part of the picture. Passing thinking blocks back correctly belongs to the job of combining adaptive thinking with tool calls, so treat it as part of this change. Anthropic's cookbook recipe "Use thinking with tools" covers both the single-call and the multi-call case, along with how to pass the blocks back.